**Q: I just set up my first Claude Code self-hosted runner. What clone URL does it receive, and can I change it?**

In Claude Code self-hosted environments (public beta on Team and Enterprise plans), a runner is the process you deploy inside your network to run cloud sessions. The control plane sends it repository URLs as HTTPS, carrying your git host's hostname. For GitHub Enterprise, that is the hostname you configured for the GitHub Enterprise integration on claude.ai.

You can change the URL before the clone with two runner flags, both repeatable: `--git-host-rewrite` swaps one hostname for another, and `--git-ssh-rewrite` turns an HTTPS URL into an SSH one. If rewriting isn't enough and you want full control over checkout, use a `checkout` lifecycle hook.